Two developers rewrite the system prompt of one Claude Managed Agents agent at about the same moment, and neither request reports a problem. Afterward the agent carries only the prompt from the more recent update; the other was replaced with no warning to either person. No conflict was raised because nothing was compared against the agent's current version number. This is the behavior of an agent update (`POST /v1/agents/{id}`) that omits the optional `version` field.